**Which setting in the Claude Managed Agents API decides whether my agent is allowed to kick off workflow runs?**

That is the multiagent workflows setting, whose request type in the beta Agents API is `BetaManagedAgentsMultiagentWorkflowsParams`. It comes in two forms. To let the agent start workflow runs, use `type: "enabled"`:

```json
{"type": "enabled"}
```

To prevent the agent from starting them, use `type: "disabled"`:

```json
{"type": "disabled"}
```

A workflow run follows a plan, which is a program that the agent writes. The enabled form has two optional fields, `inline_agents` and `predefined_agents`, that set which agents a plan can use. The disabled form has only `type`.